**Client authentication before publishing with invoiced billing**

Client authentication is a prerequisite for publishing a Linked billing app in the Claude Platform OAuth beta, and it remains one under invoiced billing. An organization has invoiced billing when Anthropic invoices it for API usage and it buys no prepaid credits. Such an organization skips the review, the domain proof, and the homepage, but it has to set up client authentication for the app before it publishes.